**A checklist before writing the infrastructure yourself**

Is there a virtualized or containerized environment for Claude to work in? Does code exist for the computer use tool's actions? Is an agent loop calling the Claude API and executing the returned `tool_use` requests through that code? Can a user start the loop from an API or a UI? A custom computer use setup needs a yes to all four. Developers who would rather begin with these parts already assembled can take the reference implementation at `https://github.com/anthropics/claude-quickstarts/tree/main/computer-use-demo`.